**A monitor-only plugin and its classification**

Consider a plugin version whose only declaration is a monitor, a background command that keeps running during a session. In the Claude Enterprise Plugins API its `components` list can be empty, because that list skips monitors, as it skips workflows, app settings, and LSP (Language Server Protocol) servers. The version is nonetheless `privileged`. A version with no listed components can even be `remote` if something else it declares qualifies. A review script that filters on `components` alone misses these cases. The value that accounts for all declarations is `reach`.